**Design note: moving a plan-then-execute workflow into the product with the Agent SDK**

**Current state.** A team runs a two-pass workflow with Claude Code in headless mode, where the `-p` flag runs it as a one-shot shell command. One script produces a plan and saves the JSON output to `/tmp/plan.json`. A second script takes the `session_id` from that file and picks the session up again with full context to carry out the plan:

```bash
claude --resume "$(jq -r .session_id /tmp/plan.json)"
```

**New requirement.** The work must now happen inside the team's own application.

**Options.** Claude Code automation runs along a spectrum, and the recommended order is to start with the option that needs the least building. Cloud scheduled tasks (formerly called routines, and a research preview) run on Anthropic's managed infrastructure and are the default for repeat work. Headless mode with `-p` suits jobs that need your pipeline and data piped through a script. The `--bare` flag serves CI that needs the same setup on every machine. The Agent SDK is meant for work that belongs inside your own product, which matches the new requirement.

**Decision.** Adopt the Agent SDK. It is a library that embeds Claude Code in TypeScript or Python applications, and it uses the same engine as the Claude Code CLI that the scripts already call.

**Integration shape.** Both languages expose a `query` function and the same primitives as the CLI. The application passes a prompt along with options, for instance `allowedTools` to control what Claude can do, a system prompt and a permission mode. Claude streams messages back, and the application iterates over them and handles each one however it needs.